**Transcripts live in sessions, so I'm guessing the Claude Managed Agents data-handling limits only touch `/v1/sessions`. Do the agent and environment routes get a different status?**

They get the same one. The data handling status of Claude Managed Agents, which is in beta, applies to three endpoints:

- `/v1/agents`
- `/v1/sessions`
- `/v1/environments`

An agent is the model, system prompt, tools, MCP servers, and skills. An environment configures where sessions run, and a session is a running agent instance. For all three endpoints, the status is not eligible for HIPAA and not eligible for Zero Data Retention (ZDR). The single exception is on the ZDR side: self-hosted Managed Agents under Legacy ZDR, where you store the data yourself.